**Worked example: one planning meeting with Zoom AI Companion**

Zoom AI Companion is the AI assistant of Zoom. It is powered by Anthropic's Claude together with other third-party models under what Zoom calls its "federated approach." This example follows a team lead through one planning meeting, using the features described in Anthropic's Claude Platform case study on Zoom.

**Before the meeting.** The lead uses Meeting Prep. Claude analyzes previous communications and helps craft an agenda and pose questions for the upcoming meeting.

**During the meeting.** The lead joins late after another call. With In-Meeting Questions, she can catch up on the part she missed by asking AI Companion "What were the key points just discussed?" or "Was my name mentioned?"

**At the close.** The team can stay with the discussion instead of taking notes. Through Meeting Summaries and meeting next steps, Claude helps generate an automated recap and the next steps.

**Afterward.** The lead wants a plan that the team can work on together. In Zoom Docs, Claude helps turn the meeting content into actionable collaborative documents, wikis and plans, which streamlines the post-meeting follow-up and documentation.